**Q: Hi, I'm new to compliance work and honestly a bit overwhelmed. We have a pile of failing tests in Vanta and I don't know where to begin. Can the Vanta plugin for Claude help me figure out an order?**

Yes, that is the job of List Tests, one of the two skills that the Vanta plugin for Claude includes to start. List Tests prioritizes failing compliance tests by framework, cloud provider, or status, so that you know what to tackle first. You ask in plain language, and one example prompt from the plugin's listing is "Show all my most important failing tests". After you have chosen a failing test, the plugin's other skill, Fix Test, can write infrastructure-as-code remediation against your local code.